**Q: My code throws away everything before a `compaction` block, which has always been fine with Claude's token-threshold compaction. Can I keep doing that now that I use async tools?**

Not in every case. With compaction at a token threshold (the `compact_20260112` edit in the Messages API), dropping the messages before a `compaction` block is normally allowed. The exception is when an async tool call was still running at the block. Then you must keep those earlier messages so that the call can still accept results.

The call finishing isn't your signal to delete them: keep them even after it ends. Compaction at a token threshold has its own rules for when those messages can be dropped again, so follow those before trimming the history.